**Q: Claude Code warns me at startup about `CLAUDE_CONFIG_DIR`, and every project seems to have a separate config. My value begins with a tilde. What's wrong with that?**

The tilde is the cause. Claude Code doesn't expand a `~` at the start of `CLAUDE_CONFIG_DIR`, so the value doesn't point to your home directory as you intended. The result is that each project gets its own config folder, which is the symptom you describe.

Claude Code 2.1.352 (December 17, 2026) added the startup warning that you are seeing; it appears when `CLAUDE_CONFIG_DIR` starts with `~`. To avoid the problem, write the path out in full so that the value doesn't begin with `~`.